**Our procurement file says we were considering the "Scale" plan for the Claude API in 2024. What became of it?**

Anthropic deprecated both the Build and Scale plans on October 8, 2024. They were replaced by a standard feature suite, which was formerly referred to as Build, along with additional features available through sales. In other words, what had been called Build carried on as the standard feature suite, and the route to anything beyond it was the sales team. Update the file to drop the two plan names. Anthropic pointed readers to its API pricing information at claude.com/platform/api for more.